**Q: Can I hide the rating buttons under replies in Claude Desktop? And would that cut off our telemetry?**

You can hide them, and the rest of your telemetry keeps flowing. Claude Desktop v20.10192.0 (2026-12-29) added `rateChatsEnabled` for third-party (3P) deployments. Setting it to `false` removed the Good response and Bad response buttons that appear under Claude's replies.

It wasn't a general telemetry switch. With `rateChatsEnabled` set to `false`, your organization's telemetry collector still got the app's other events. An administrator who only wants the two buttons gone from users' chats can set this one value and keep receiving those events.